**Q: In my Claude Code mod's `tool.call` hook, can TypeScript know the arguments of a specific tool? I'm interested in both built-in tools and MCP tools.**

Two generated files in the mod's `.claude-plugin/types/` directory cover this. `claude-code-tools/index.d.ts` declares the inputs and results of the built-in tools, so a check like `e.tool === 'Bash'` narrows `e`, the event object that your hook receives. `claude-code-mcp/index.d.ts` declares the inputs of the session's MCP tools. It is updated when the mod hot-reloads with a server connected, so an MCP server's tool inputs reach the file on such a reload.

Claude Code (v2.1.287 or later for mods) writes these files when it loads a mod through `--plugin-dir` in an interactive session, or loads one that Claude wrote for you.